**What date belongs in `onboarded_at`?**

*I'm creating Claude API user profiles for customers who joined us long ago. Is `onboarded_at` today's date, and can I send just a year and month?*

Use the moment the entity opened its account with your platform. For an `application` profile (an individual end-user), that is when the person signed up. For a `passthrough` profile (a company you resell Claude access to), it is when the company became your customer. A partial date won't do: the value must be a complete RFC 3339 timestamp, no more than 1 minute in the future.

```json
{"external_user_details": {"onboarded_at": "2025-03-14T09:30:00Z"}}
```

The field is optional on the beta `POST /v1/user_profiles` endpoint. The legacy `user-profiles-2026-08-18` beta header takes the top-level `external_user_onboarded_at` instead, and `user-profiles-2026-03-24` does not accept `external_user_details` either.